**How to cache a long system prompt with the Claude Java SDK, in four steps**

Prompt caching in the Claude API is requested by attaching a `CacheControlEphemeral` marker to content. These steps apply it to a lengthy style guide used as a system prompt for `claude-opus-5-6`.

**1. Measure the text.** The token counting call reports how many input tokens a request holds. Import `com.anthropic.models.messages.MessageCountTokensParams` and read `inputTokens()`, which comes back as a `long`.

```java
long size = client.messages().countTokens(
    MessageCountTokensParams.builder()
        .model("claude-opus-5-6")
        .addUserMessage(styleGuide)
        .build()
).inputTokens();
```

**2. Turn the system prompt into blocks.** A string handed to `.system(String)` has nowhere to hold cache control. Wrap the text in a `TextBlockParam` and pass a list to `.systemOfTextBlockParams(...)`.

**3. Pick a lifetime, if you want to.** The `.ttl(...)` call on `CacheControlEphemeral.builder()` is optional. It accepts `CacheControlEphemeral.Ttl.TTL_1H` (one hour) or `CacheControlEphemeral.Ttl.TTL_5M` (five minutes).

```java
MessageCreateParams params = MessageCreateParams.builder()
    .model("claude-opus-5-6")
    .maxTokens(16000L)
    .systemOfTextBlockParams(List.of(
        TextBlockParam.builder()
            .text(styleGuide)
            .cacheControl(CacheControlEphemeral.builder()
                .ttl(CacheControlEphemeral.Ttl.TTL_1H)
                .build())
            .build()))
    .addUserMessage("Edit this paragraph to match the guide.")
    .build();
```

**4. Confirm the result.** Two accessors on the response's usage object show what the cache did: `cacheCreationInputTokens()` and `cacheReadInputTokens()`. Print both on the first request and again on a repeat to see whether hits occur.

```java
Message response = client.messages().create(params);
System.out.println(response.usage().cacheCreationInputTokens());
System.out.println(response.usage().cacheReadInputTokens());
```